Leftover files are leaking between jobs at a 3D-print quoting service. Each customer's model is analysed by a Claude agent, all on one long-lived machine, and a cleanup cron job keeps missing temporary meshes. The team wants a brand-new container for every session.

For self-hosted Claude Managed Agents, the `ant` CLI poller has an `--on-work <script>` flag that runs your script once per work item. The script can launch the fresh container. On the host:

```sh
ant beta:worker poll --environment-id env_... --on-work ./start-container.sh
```

Inside the container, the entrypoint is a different subcommand:

```sh
ant beta:worker run --workdir /workspace
```

One exception changes the entrypoint. The CLI worker does not mount memory stores, so a session that needs them runs the SDK worker, `EnvironmentWorker.handle_item()`, inside the container instead.